# Troubleshooting: an MCP Task ended without a usable result

**Applies to:** Claude Managed Agents (beta, header `managed-agents-2026-04-01`), sessions with async tools. An MCP Task is a call that an MCP server runs and that can outlast the usual time limit for an MCP tool.

## The session went idle with an error

The session may have required reauthentication before the task ended, in which case the script doesn't get the result.

- **Claude Platform on AWS:** this happens 6 hours after the last user event. A `user.message` sent before that point prevents it on the primary thread. The message doesn't reauthenticate a subagent's thread, so move long tasks to the primary thread.
- **First-party Claude Managed Agents:** this can happen once a session is several days old. Use a new session for long tasks.

## The task was canceled at the session budget cap

When the session reaches its cap and MCP Tasks are the only calls running on a thread, the server cancels them and ends their scripts. Those scripts' open calls are closed too, even calls that were waiting for your answer.

## The call closed with an error result

Anthropic's server checks a task's status until the task ends. In some cases it closes the call with an error result instead. Whether the MCP server is asked to cancel depends on the case:

| Case | Cancel request sent |
| --- | --- |
| Anthropic's server ends the script, such as at an interrupt | Yes |
| The task asks for input, which a session can't give | Yes |
| The call reaches its time limit | No |
| The MCP server rejects a status check | No |
| Status checks keep failing | No |

An error result doesn't prove that the work stopped, because it might still complete on the MCP server. Check there before repeating the operation.